**Q: Inherited a grader for a Claude API eval and I have little time before the full run. Fastest ways to see if it's unreliable?**

Do two checks on the grader, the function that turns an output into a score.

Start by reading a handful of outputs it marked wrong. When more than roughly one in ten look like the grader's mistake, fix the grader before any full pass.

Next, run it twice on one identical output. A changed result means grader variance, which sits on top of the model's own variance. In that case measure the grader variance and report it. The grader should be either deterministic or have a known, measured variance.